**Q: There's an endpoint I need that has no method in the PHP library. Should I drop down to raw Guzzle and rebuild auth and retries myself?**

There's no need. The Anthropic PHP SDK's client has a general `request` method for undocumented endpoints, and calls made through it keep authentication, retries and the client's other features:

```php
$client = new Client();

$response = $client->request(
    method: 'post',
    path: '/undocumented/endpoint',
    query: ['dog' => 'woof'],
    headers: ['useful-header' => 'interesting-value'],
    body: ['hello' => 'world']
);
```

The named arguments map onto the parts of an HTTP request: `method` is the verb, `path` is the endpoint, and `query`, `headers` and `body` each take an array. Replace the placeholder values with your own.